**Ask Claude, or do it yourself? Questions about Claude Code errors**

Some Claude Code errors clear when Claude rewrites its call. Others need the person at the keyboard.

*Claude tried to use a skill and I saw `Claude couldn't run /<name>. It runs only when you type it at the prompt.` Can Claude retry?*
No. That skill can be invoked only by you. Type `/<name>` at the prompt yourself.

*In auto mode, an edit keeps failing with `This edit changes the frontmatter of a protected file`. Who makes the change?*
You do. If the edit continues to fail, open the protected file and edit its frontmatter directly.

*What about `Environment variable <name> contains null bytes`?*
This is also your job, and it has two steps. Strip the null bytes out of the variable's value, and then restart Claude Code.

*A call came back with `This call was refused: it, or a script it names, holds or reads the account's email address`. Do I need to change anything?*
Claude can handle this one. Tell it to retry the call without the address. Note that the refusal isn't a security boundary.

*Claude Code says `This command's variables and substitutions expand to more text than the permission check reads, so it was not run`. What should I ask for?*
Request a command that uses fewer or shorter variables and substitutions. The original did not execute, because its expanded text exceeded what the permission check reads.

These answers hold in the CLI, the Desktop app and cloud sessions.